**After registering my key, do the later steps refer to it by the display name I picked, or by the KMS ARN?**

Neither. They use the external key ID, which has the form `ekey_<id>`. When you create a customer-managed encryption key (CMEK) external key with the Admin API on Claude Platform, the response looks like this:

```json
{
  "type": "external_key",
  "id": "ekey_<id>",
  "display_name": "<friendly-name>"
}
```

The `id` field is the external key ID. Copy it, because both remaining calls need it: the one that validates the key and the one that attaches the key to a workspace. In the Python SDK, you read it from the returned object as `external_key.id`.